**How to count Salesforce outcomes with the Common Room roi-attribution skill**

The roi-attribution skill belongs to the partner-built Common Room plugin in Anthropic's knowledge-work-plugins repository. It ties sales reps' Common Room activity to Salesforce opportunities. Once the user has confirmed a definition (stages, opportunity types, amount field, timing), the skill has Claude count outcomes as follows.

1. **Pick the call by bucket size.** For 100 or fewer opportunities, make one call with `limit` 100 and these properties, then count and sum the results directly:

```
[stage, amount, created, close, "recordCount"]
```

Larger buckets get one `recordCount` call with `limit` 1 for each combination of month, stage group and type. Their amounts come from paging through the amount field alone.

2. **Write the date filter correctly.** CRM date fields accept `between`, `after` and `before` with ISO dates. Set `max` to the day after the window's last day, so a window whose last day is 30 September 2026 takes `2026-10-01`. An end-exclusive window uses its own `end` date. Avoid `op: "in"` with a duration, which returns nothing on these fields.

3. **Separate the doubtful records.** Opportunities with a $0 or blank amount are reported on their own. Created timestamps are compared too: several opportunities created in the same second point to a bulk import or migration, and for those records "created after the action" is weak evidence.

4. **Reuse monthly totals for correlation.** When the user asks how much of all pipeline Common Room sourced, the skill's path C sets these monthly outcomes beside monthly activity (`records` by `["month"]` with the sourced `repMetrics`, the action types agreed as able to source a deal). The result is labelled "correlation, not attribution", and the activity counts are called attempts because failed and in-progress sends are included.